`--exec-path` is the `claude self-hosted-runner` flag that names a wrapper script, an executable the runner starts in place of the Claude Code binary for each session. The environment variable `SELF_HOSTED_RUNNER_EXEC_PATH` is the alternative to the flag. Set one of them when you start the runner, and replace `<writable-dir>` with your own directory:

```bash
claude self-hosted-runner --environment-secret-file /etc/claude/environment-secret --base-dir '<writable-dir>' --exec-path /etc/claude/session-wrapper.sh
```

Claude Code self-hosted environments are in public beta on Team and Enterprise plans.